**How long can code keep executing in a `Terminating` sandbox pod after a session finishes? Running self-hosted Claude Managed Agents on Kubernetes.**

Up to 6 minutes on a `Ready` node. The dispatcher, the component that starts sandboxes on Kubernetes, deletes a session's sandbox minutes after the session ends. From then on, the usual commands that look up and stop the sandbox by session ID find nothing, although the pod's code can still be running while the pod shows `Terminating`. Deleting it a second time doesn't always shorten the wait, and `--force` only hides the pod. Before you take action against it, decide whether to copy the session's files, because `/workspace` can go with the pod.